How the input of a strict tool (one marked `strict: true`) behaves during streaming is explained in the Claude API guidance with models newer than Claude 5.5 in mind. Someone debugging a streamed tool call on Claude Sonnet 5 should not assume that those explanations match the model in use, since Claude 5.5 and earlier models and Claude Mythos Preview fall outside them. The explanations are the strict tool input notes found in "Fine-grained tool streaming" and in "Streaming messages".